If a Claude apps gateway stops booting after an admin switches it to applying every matching policy, two causes are worth checking among those possible. Look for `disableAllHooks`, `allowedHttpHookUrls` or `httpHookAllowedEnvVars` in a policy other than `match: {}`. Then search all policies, `match: {}` too, for a `Read` or `Edit` rule with a `!` negation in `permissions.deny` or `permissions.ask`. The gateway rejects both at startup whenever the `managed` block of `gateway.yaml` sets `policy_mode: layered`.